**Who delivers the findings after the long job**

A developer building a market research assistant has many agents survey competitor product pages in the background. She wonders whether her own code must gather the outcome and feed it back to the main agent once the survey ends.

In Claude Managed Agents (beta), that survey is a workflow run: the execution of a program that the agent wrote to run other agents and combine their results. When the run ends, the agent that the session runs gets a turn to read what the run did. From there it can answer the user with the findings, or it can start another run, perhaps a closer look at three competitors. Her interface shouldn't depend on an immediate reply, because in some cases that turn comes later or doesn't come. The `workflow_run.status_ended` event marks the run's end.